The `body` request option in the Anthropic TypeScript SDK substitutes your value for the complete request body. Used on `client.messages.create()`, it removes `model` and `messages` from what is sent. Its counterpart, `query`, replaces any query parameters the method sends, so repeat those inside your `query` object. Both are passed in the last argument of the call.

```typescript
// query becomes the full set of query parameters for this request
await client.messages.batches.retrieve(id, {}, { query: { baz: "value" } });
```